# Checklist: when linking a bank to Claude's Personal Finance doesn't take

Personal Finance (beta; Pro, Max, and Ultra plans; US only) links banks through Plaid, the network that handles your bank sign-in so that Claude doesn't see your password. Work through these checks when a link goes wrong.

**Did you see "Nothing new was linked." or "[Bank] is already linked."?**
- [ ] Both messages mean Claude found no new account.
- [ ] To add an account, link the bank again. In Plaid, share the new account along with every other account you want Claude to read.

**Did the link fail from Claude Desktop or Android?**
- [ ] Complete the link in the browser that Claude opened.
- [ ] Don't reload Plaid's page.
- [ ] From Claude Desktop, confirm that the browser is signed in to Claude with the same account.

**Is the bank absent from your linked accounts?**
- [ ] Give it a minute or two, then reopen Personal Finance.
- [ ] A bank that still doesn't appear wasn't saved, so link it again.
- [ ] Finish within 10 minutes.
- [ ] Don't close Plaid yourself.
- [ ] Go back to Claude right away.

**Do you still need help?**
- [ ] On the web, click your initials or name in the lower left corner, then "Get help."
- [ ] Keep your bank login and full account numbers out of the request. Don't share them with anyone, and that includes Support.